A bilingual graphic designer is puzzled twice. The first time she spoke with Claude on her French-language phone, it answered aloud in French. She later set the spoken language to English, and now, after switching the Claude app's menus to French, the spoken replies stay in English.

Both results match how Claude's voice mode handles language. Until a user chooses a voice language, voice mode may start in the device's language. Once a voice language has been chosen, changing the app's display language doesn't alter it.

To hear French again, she can change the voice language on mobile in Settings > Voice and dictation by tapping "Language" under Voice mode. She can also ask Claude to switch languages in the middle of a voice conversation. French, like all voice languages other than English, is in beta.